A Flutter app may fail to initialize the Zoom Video SDK and give no clear error string to explain why. For that case, the Flutter setup guide in the Zoom plugin for Claude suggests showing the failure's `code`, `message` and `details` in UI logs. The developer gets those values by wrapping the SDK's `initSdk` call, such as `await zoom.initSdk(InitConfig(domain: 'zoom.us', enableLog: true));`, with `PlatformException` handling.